**The "Personal account" option in the Microsoft 365 connector**

"Personal account" is a way to link a consumer Microsoft account, such as an Outlook.com, Hotmail, Live or MSN address, to Claude through the Microsoft 365 connector. It connects Outlook and OneDrive and needs no admin setup. The option is offered on Free, Pro, Max and Ultra plans. People on Team and Enterprise plans aren't shown it.